At a print shop, Claude projects carry a tag for the press they support. A developer keeps mixing up the text that lists every press with the text that picks a single one.

The Usage and Cost Analytics API uses two different spellings (beta, header `analytics-usage-cost-2026-08-24`). A group-by value begins with `tags.` and returns a row per tag value. A filter begins with `tags[` and keeps only usage with the given value:

```
group_by[]=tags.claude_project[press]
tags[claude_project][press][]=offset-2
```

Any key and value can replace `press` and `offset-2`, but `claude_project` never changes.

The forms also differ in what request logs can capture. The filter puts both key and value in the URL. Grouping keeps the value out, and the code then reads the `offset-2` rows, though the key is still in the URL and the request must stay within the limits on grouping by project tag.